**Q: My worry with the `anthropics/healthcare` fraud-detection skill is that the AI review stage can tack on new findings or bump up the dollar amounts. It's allowed to do that, isn't it?**

It is not. In Anthropic's skill, the Adjudicate stage, where agents review the findings that need judgment, may dismiss a finding or downgrade it, and must give an auditable reason. It never adds a finding, and it never changes a finding's dollars. The later Synthesize stage writes investigator narratives. Those narratives are kept separate, are clearly marked as model output, and never introduce a number that the deterministic floor did not compute. The floor is the zero-model Detect stage that runs before both.